**What do I send to rotate the secret on a Claude Tag Bundle credential?**

Update the credential with an `auth` object that contains its `type` and the new secret. In the Claude Tag API (beta, Claude Enterprise organizations only), the secret in an update takes the place of the stored one. What counts as the secret depends on the type:

| Type | Secret in `auth` |
| --- | --- |
| `bearer` | `headers`, with every header and its value |
| `basic` | `username` and `password` |
| `gcp_service_account_key` | `key` |
| `oauth2_jwt_bearer` | `private_key` |

For `bearer`, send the full header list even if only one value is new. For `basic`, send both fields together. The API can't rotate the secret of a credential whose `read_only` field is `true`; updating one returns `400` with `credential_read_only`.